QuickDesign's verb library, in the skill's avatar reference (quickdesign plugin, anthropics/claude-plugins-community), gives the default edit-style triggers, phrasings that ask the image model to alter the avatar photo in place. `@Image1` refers to that photo:

- "Edit @Image1 to add..."
- "Modify @Image1 by adding..."
- "Take @Image1 as-is and only change..."
- "Preserve every pixel of @Image1 except for..."
- "Keep @Image1 unchanged. Add..."
- "Same exact image as @Image1, but with..."